A tabletop game publisher generates sprawling campaign settings with Claude. Some runs halt because they hit the output cap, and others because they ran too long on the server. Nothing broke on the network, yet the setting is unfinished.

Resumable Messages, a beta feature that the Messages API request must enable, gives these endings their own steps. When such a stream reaches `max_tokens` or the server timeout, it ends with a stop reason. The application then inspects the stream's `message_delta` event. If the event includes a resumption token, the stream can be resumed.

Two checks belong in the publisher's code. It has to confirm that the token is present, since resuming depends on it. It also has to handle errors, because the server timeout can in some cases end in a `timeout_error` and not a stop reason.